**`items.skills.anthropic` and `items.skills.custom` in `anthropic_beta_agents`**

`items.skills.anthropic` and `items.skills.custom` have the same shape in the `anthropic_beta_agents` data source of the Anthropic Terraform provider (public beta). Each has the read-only fields `skill_id` and `version`, both of type String. The type of `version` differs elsewhere in the schema: for a predefined workflow agent, a saved agent that a workflow run's plan can use, `version` is a Number.

```text
items.skills.anthropic.skill_id  (String)
items.skills.anthropic.version   (String)
items.skills.custom.skill_id     (String)
items.skills.custom.version      (String)
```